`terraform import` works with `anthropic_federation_issuer`, the Anthropic Terraform provider resource for a registered external OIDC identity provider. The command takes the resource address followed by the ID of the existing federation issuer. In the documented example the address is `anthropic_federation_issuer.example_federation_issuer`, and the ID is shown as a placeholder in single quotes.

```shell
terraform import anthropic_federation_issuer.example_federation_issuer '<federation_issuer_id>'
```